**I already have AWS profiles configured on my laptop. Am I right that the Anthropic Computer Use Demo can reuse them for Bedrock?**

Yes, and the demo's README marks this as the suggested way to authenticate with Bedrock. You use the host's AWS credentials file together with an AWS profile: pass the profile name in `AWS_PROFILE`, and mount `$HOME/.aws` to `/home/computeruse/.aws` inside the container.

```bash
export AWS_PROFILE=<your_aws_profile>
docker run \
    -e API_PROVIDER=bedrock \
    -e AWS_PROFILE=$AWS_PROFILE \
    -e AWS_REGION=us-west-2 \
    -v $HOME/.aws:/home/computeruse/.aws \
    -v $HOME/.anthropic:/home/computeruse/.anthropic \
    -p 5900:5900 \
    -p 8501:8501 \
    -p 6080:6080 \
    -p 8080:8080 \
    -it ghcr.io/anthropics/anthropic-quickstarts:computer-use-demo-latest
```

The command also sets `API_PROVIDER=bedrock` and `AWS_REGION=us-west-2`. Your credentials need appropriate permissions to use Claude on Bedrock.